**Does the date suffix go in `type`, `name`, or both when declaring Claude's tool search tool?**

Only in `type`. The `name` has no date. The Claude API offers two variants of the tool search tool, which lets Claude find tools in your catalog on demand, and each has its own pair of values.

Regex variant:

```json
{
  "type": "tool_search_tool_regex_20251119",
  "name": "tool_search_tool_regex"
}
```

BM25 variant:

```json
{
  "type": "tool_search_tool_bm25_20251119",
  "name": "tool_search_tool_bm25"
}
```

Put the entry in the `tools` array next to your own tool definitions. One warning applies: never add `defer_loading: true` to this entry. That flag is for the tools Claude should discover through search, and the search tool itself has to stay loaded. Both variants work on Claude 4.5 and later models.